**Q: Our AWS instance metadata service was moved to a different address. How do I tell the self-hosted Agent Proxy?**

On AWS, set the `AWS_EC2_METADATA_SERVICE_ENDPOINT` environment variable before Claude Code's self-hosted Agent Proxy starts. It has no default and exists for a moved instance metadata service. The value is a full URL beginning with `http://` or `https://`, and its host must be an IP address. The address below is only an example:

```bash
export AWS_EC2_METADATA_SERVICE_ENDPOINT=http://10.0.0.5
```

A URL with a host name is refused, so use the IP address even if the service has a name. The proxy doesn't send session traffic to the address that you configure here.